`errored` is the result that a request in a Claude API message batch receives when it's marked for a Linked billing customer to pay. The error type that comes with it is `invalid_request_error`. Linked billing, currently in beta, lets a customer's Claude organization pay for usage in your product, but Message Batches aren't among the endpoints that can bill a customer. To avoid this result, send batched requests with `bill_to` set to `self` or with no `billing_policy` field.